A backend developer named Jonas has a script that builds its own request bodies for Bedrock and names the content filter inside each one. His company moves model access behind the Claude apps gateway, he points the script at the gateway's `/v1/messages` endpoint, and the calls come back with status 400.

The body field is the cause. His administrator has set a `guardrail` block on the gateway's Bedrock upstream, the `gateway.yaml` entry that applies an Amazon Bedrock guardrail to every inference request sent through it (Claude Code v2.1.281 or later on the gateway server). When a `/v1/messages` request carrying an `amazon-bedrock-*` body field, such as `amazon-bedrock-guardrailConfig`, reaches a Bedrock upstream that has `guardrail` set, the gateway answers 400.

Jonas deletes `amazon-bedrock-guardrailConfig` and any other `amazon-bedrock-*` field from the body. The guardrail configured on the upstream still applies to his requests.